Feedback written mostly in Hindi, with English terms kept where they are relevant, as with scientific vocabulary, is what Claude readily generated for students in one Indian assessment project. The claim comes from Sravana Chandra, AI Lead at the education nonprofit Pratham, who credited Claude's linguistic capabilities. The mixed Hindi and English feedback was produced for Pratham's practice assessment system, the Anytime Testing Machine.